**Scoping Inference hooks by role: where is the setting?**

*Does this feature have to cover the whole company, or can I pick by job function? I can't find any such control.*

You can scope it by role. Inference hooks, a Claude Enterprise feature that holds prompts and tool calls for an allow or deny verdict from your AI security server, has a **Who is inspected** section on its settings page in claude.ai. That whole section sits behind a single switch called **Limit by role**. Turn it on and **Inspect** starts on **Everyone except excluded roles**, with the excluded roles selected underneath. The other choice is **Only selected roles**. Configuring Inference hooks requires the `organization:manage` permission, which only the Owner and Primary owner roles hold.